The `--format` flag, available globally in the Anthropic CLI (`ant`), takes one of seven values: `auto`, `json`, `jsonl`, `yaml`, `pretty`, `raw` or `explore`. The default is `auto`, which produces indented JSON, and `explore` is an interactive TUI (terminal user interface).

```sh
ant models list --format json
```

One exception to the default matters: at a terminal with no `--format`, list and retrieve commands (and `stream` before `ant` 2.17.0) open `explore`.